A data scientist at a retailer tells his administrator, Lena, that Claude Code started behaving like the backend team's setup overnight. Nobody moved him to another group, so Lena suspects that someone reshuffled which teams get which configuration.

With group-based managed settings, Claude Code uses an assignment list: a ranked mapping of user groups to settings profiles, plus an optional catch-all profile for users who are in no listed group. When that list is replaced, the Claude Compliance API records the activity `org_claude_code_managed_settings_assignments_updated`.

```http
GET /v1/compliance/activities?activity_types[]=org_claude_code_managed_settings_assignments_updated
```

The record describes a replacement of the list. It names the `actor` and can include the new ranked entries in `ranked` and the catch-all in `catch_all_profile_id`. Lena can look there for the data science group and see which profile it was given.